A Claude coding agent that operates on untrusted code should be limited to a constrained working directory and to an allowlist of permitted commands. The application is in a position to impose those limits because it executes the tool calls itself, on the client side, and therefore controls access to files and commands. This client-executed model applies to both tools in the Claude API coding agent pattern: the text editor tool and the bash tool.